**How does Claude Desktop stop shell commands in a Code session from touching everything on my users' machines?**

It uses two separate sandboxes, each driven by one configuration key. Setting `allowedEgressHosts` gives you a network sandbox, which limits the hosts that shell commands can reach. Setting `allowedWorkspaceFolders` gives you a filesystem sandbox, which limits the files that shell commands can change.

One catch: Claude Desktop's values are not always the final word. Claude Code has its own managed settings, and these can replace the sandbox and other policy values that Claude Desktop supplies. If your organization deploys both, check the Claude Code managed settings when a Code session behaves differently from what your Claude Desktop configuration says.